# Audit checklist: is the files-and-batches Deny on a Claude Platform on AWS workspace complete?

This checklist applies to AWS IAM policies that restrict a Claude Platform on AWS workspace handling Zero Data Retention (ZDR) data that must not persist server-side. All actions belong to the `aws-external-anthropic` namespace.

1. **Both creation actions are denied.** `CreateBatchInference` and `CreateFile` stop batch processing and file upload on the workspace. These two block creation only, and any file or batch action left off the list remains undenied.
2. **The requirement is clear.** Continue to the next items if the workspace must never hold files or batches.
3. **The file group has four entries.** Beyond `CreateFile`, look for `GetFile`, `ListFiles` and `DeleteFile`.
4. **The batch group has five entries.** Beyond `CreateBatchInference`, look for `GetBatchInference`, `ListBatchInferences`, `CancelBatchInference` and `DeleteBatchInference`. `GetBatchInference` authorizes downloading results as well as reading metadata.
5. **The total is nine.** A shorter list is not a complete lockdown.
6. **An Allow policy is attached too.** A Deny-only policy grants no permissions.

A policy that passes items 1 to 5:

```json
{
  "Version": "2012-10-17",
  "Statement": [
    {
      "Effect": "Deny",
      "Action": [
        "aws-external-anthropic:CreateFile",
        "aws-external-anthropic:GetFile",
        "aws-external-anthropic:ListFiles",
        "aws-external-anthropic:DeleteFile",
        "aws-external-anthropic:CreateBatchInference",
        "aws-external-anthropic:GetBatchInference",
        "aws-external-anthropic:ListBatchInferences",
        "aws-external-anthropic:CancelBatchInference",
        "aws-external-anthropic:DeleteBatchInference"
      ],
      "Resource": "arn:aws:aws-external-anthropic:us-west-2:123456789012:workspace/wrkspc_01AbCdEf23GhIj"
    }
  ]
}
```